**Deciding how much network access a Claude Managed Agent gets**

Start by asking whether the hosts that the agent must contact can be written down ahead of time. When they can, give the sandbox narrow access that covers the job's needs and nothing more, which in Claude Managed Agents means choosing `limited`. If the destinations are impossible to enumerate beforehand, `unrestricted` is the fitting choice. Either way, state the decision yourself and do not leave it to the API default. It is recorded in the environment's `networking` setting.